Ravi is adapting a reference shopping agent for a wine merchant and wants CI to catch anyone who accidentally destabilizes the cached prompt. Anthropic's `anthropics/commerce-agents` repository tests this in three files. `tests/test_role_registries.py` builds each role's prompt and tools twice and compares bytes, checks the cache marks, and checks that non-prompt settings change nothing. `commerce-common/tests/test_prompt_assembly.py` covers the block builders, the context clock, the rolling marker (the breakpoint on the newest persisted message) and the cases where it is skipped. `tests/test_turn_loop.py` pins both the shopping and merchant loops to the same blocks, marker and clean history. The repository's commerce-prompt-caching skill says a deployment's tests carry the same three checks, so Ravi writes all three into his own suite.